An alert that says only "poor quality" confuses the teachers who use Renato's Windows classroom app, because they cannot tell whether sound, camera or slides are affected. The Zoom Meeting SDK for Windows identifies the stream with the `MeetingComponentType` enum, which arrives as the first parameter, `type`, of the `onUserNetworkStatusChanged` callback. It has four values:

```cpp
enum MeetingComponentType {
    MeetingComponentType_Def = 0,   // Default/unknown
    MeetingComponentType_AUDIO,     // Audio component
    MeetingComponentType_VIDEO,     // Video component
    MeetingComponentType_SHARE,     // Screen share component
};
```

Three values name real streams, and `MeetingComponentType_Def`, equal to 0, means default or unknown. The service quality example in the Zoom plugin of Anthropic's knowledge-work-plugins repository handles the enum with a `switch` that maps the three streams to "Audio", "Video" and "Share" and sends everything else to a `default` case labelled "Unknown". Renato can put that label into his alert text.